The head of a campus teaching center is asked to recommend material on working with AI. Students want something for themselves, instructors want something different, and a few colleagues plan to teach the topic.

Anthropic Academy has four resources that Anthropic lists for students, educators, and administrators in higher education:

- "AI Fluency for students"
- "AI Fluency for educators"
- "Teaching AI Fluency"
- "AI Fluency: Framework & Foundations"

Going by the titles, she could point students to the first, instructors to the second, and the colleagues who will teach the topic to the third. Anthropic presents the four together as what is needed to integrate AI thoughtfully into an educational environment.